On Claude Mythos Preview, or on any Claude 4.7 or earlier model, an image returned by a Model Context Protocol (MCP) tool never comes through the Messages API. The same holds for a Microsoft Foundry deployment hosted on Azure, for a tool call that reports an error, and for a request sent without `mcp-client-2026-11-21`. Any one of these conditions is enough, and the omission is certain: they are the cases in which the beta MCP connector always drops tool images.